A caller's stored conversation keeps a change even after a gateway has worked around the failure that the change caused. Picture a proxy that receives a 400 error from the Claude API, on a model with preserved thinking, because something before a thinking block was altered, and then gets the request through anyway. The history on the caller's side still carries the change, so the proxy, gateway or library should report that it recovered from a prefix check error.